Kenji returns raw MongoDB documents from his tool handler and finds that they hold timestamps and database-generated IDs that are not plain JSON values. He has been patching fields one at a time and keeps missing nested ones.

Custom tool results go back to a Claude Managed Agent as JSON, so the Claude Cookbook's MongoDB fraud review agent runs documents through one recursive Python helper:

```python
def _jsonable(value):
    if isinstance(value, dict):
        return {k: _jsonable(v) for k, v in value.items()}
    if isinstance(value, (list, tuple)):
        return [_jsonable(v) for v in value]
    if isinstance(value, datetime):
        return value.isoformat()
    if isinstance(value, (str, int, float, bool)) or value is None:
        return value
    return str(value)
```

The helper descends into dicts, lists and tuples, so nesting is handled. A `datetime` becomes an `isoformat()` string, basic values and `None` pass through unchanged, and everything else, a BSON `ObjectId` included, is converted with `str()`.